**I've been hunting through autocomplete in the TypeScript SDK for a dedicated "define outcome" method on Managed Agents sessions. Am I missing it?**

The method you want is the one that also sends messages. In Claude Managed Agents, `user.message` and `user.define_outcome` are both events, and `client.beta.sessions.events.send` delivers either. Its first argument is the session ID, and its second is an object with an `events` array. The `type` field of the event decides what you are sending:

```typescript
await client.beta.sessions.events.send(session.id, {
  events: [
    {
      type: "user.define_outcome",
      description: "Write a summary as report.md",
      rubric: { type: "text", content: "- No empty sections remain" },
    },
  ],
});
```

For a plain instruction, put a `user.message` event in the array instead. Although `events` is an array, a kickoff uses one of these two types, never both.